The invoice-chase skill in Anthropic's Small Business plugin varies the body of an overdue-invoice reminder by tone, on top of the invoice details that every email contains. A Gentle email adds one acknowledgment sentence, such as "I know things get busy". A Neutral email adds nothing and gives facts only. A Firm email adds one deadline sentence, such as "Please remit by [date]".